**I came back after a long lunch and my finished Claude Code background session had no process anymore. Did I lose the conversation?**

The conversation is still on disk. Attach or reply, and the session picks up where it left off.

What you saw is the supervisor, the service that runs background sessions, freeing resources. It can stop a session's process when the session is finished or waiting for your next message and has also been unattached for an hour or more. If you want a particular session's process to stay up, pin the session with `Ctrl+T`. Agent view is in research preview, so its keyboard shortcuts may change.